"Can I run it exactly as published and call the job done?" asks an engineer at a ski resort operator, who is wiring a lift-maintenance log into claude.ai and has found a ready-made set of container files.

Those files deploy the stack for an MCP tunnel in Claude Enterprise, which lets the organization add its MCP servers as connectors. Anthropic presents the Docker Compose version (the `.env` file, `docker-compose.yaml` and the config files) as a reference deployment. The engineer who deploys it is responsible for adapting it to the organization's security requirements.

In practice, the engineer takes the files as a starting point on a Linux host with Docker Compose 2.24 or later and checks them against the resort's own rules. One example is deciding who can run processes on that host, since the proxy, `mcp-proxy`, doesn't authenticate its caller.